**"Describe the outcome, not the steps" in Claude Code prompts**

"Describe the outcome, not the steps" is one of the patterns behind the example prompts in the Claude Code prompt library. It means telling Claude Code what result you want and leaving it to find the files that matter. The following prompt works even though it contains no file path at all:

```text
add rate limiting to the public API and make sure existing tests still pass
```

The request states a goal (rate limiting on the public API) and a condition (existing tests keep passing), and Claude Code locates the code to change.